**Entering one organization ID or several**

After a merger, a systems administrator at a publishing house has to let staff sign in to Claude Desktop with accounts from either of two Claude organizations. His first instinct is to type both IDs into the device profile separated by a comma.

The `forceLoginOrgUUID` key in a Claude Desktop managed profile has a specific format. A single ID is entered bare, without braces or quotation marks. Several organizations are entered as a JSON array written as one string:

```
["ID-1","ID-2"]
```

He replaces the placeholders with the two organization IDs. The format matters because if Claude Desktop can't read the value, the app uses only the managed profile and the Enterprise Admin Console's settings stop applying. The key needs Claude Desktop 2.37337.0 or later, and the app should be restarted once the profile reaches the device.